Before a new season, a youth soccer coach wants to clear last year's chats from Claude Pro. He hesitates over the "Delete" button, worried that his project of training drills or his account details might disappear along with them.

Deleting a conversation on Claude's consumer products, such as Claude Free and Claude Pro, does not remove the other data associated with the account. Projects and account information are kept until the user deletes them or deletes the account. The coach can remove old conversations on claude.ai or in the iOS and Android apps, and the project remains.

The rule also means that clearing chats is not a way to wipe everything. If he wanted the project gone, he would have to delete it himself. Deleting the account removes all associated data, but that is permanent and can't be recovered.